**I ran `helm template` on the Claude Enterprise MCP tunnel chart and now have a long `rendered.yaml`. What am I meant to check? One image has a digest that doesn't match Anthropic's, and I'm nervous.**

Go through every `image` entry in `rendered.yaml` and confirm that it carries a digest that you verified. A digest identifies the exact image that the cluster will run.

One mismatch can be legitimate. If your network uses a forward proxy and you built your own image on top of a verified one for that proxy, that image has your own digest. Check whether the odd entry is that image. Every other image should match a digest from your verification.